`Bundled Claude Code version` and `SSH helper version` are two values in the Claude Desktop release notes that tell an administrator what to preinstall on Linux hosts for SSH remote sessions. The first is the version of Claude Code to download. The second is the version of the remote server, the program that Claude Desktop runs on the host alongside Claude Code. Read both values from the entry for the Claude Desktop release that the users' devices will run.